# When Claude Desktop asks for approval: the v19.56994.1 changes

An approval is a question that Claude Desktop puts to a person before Claude acts. In third-party (3P) deployments, v19.56994.1 (2026-12-22) changed when that question appears for four features.

File transfers with managed MCP servers, where an admin had turned them on, moved to one question per server and direction. Claude asks before the first file it sends to a server, and before the first file it saves from it. A scheduled task moves no files until a user has approved. The release put the size limits at 499 MB for files that Claude sends and 500 MB for files that it saves.

Slide decks and designs lost their repeated questions. In Manual mode, a task asks before it makes one and again before the first save, and later saves go ahead unasked. Scheduled tasks gained the ability to make and save them without any question.

Live artifacts lost their question altogether, since a page no longer asks before it first uses Claude. The app still limits the number of requests, which count toward the organization's usage. Setting `artifactsClaudeEnabled` to `false` stops artifacts from using Claude.

The last change concerns Auto mode, in which a safety check decides on most actions in place of a person. If `autoModeEnabled` is `true`, new scheduled tasks and projects with a main chat start in Auto mode. A mode that a person picked for a project or task is kept.